The lever lists in a measured search plan record which latency changes, or levers, a Claude API workload will and will not test on its eval. The "in" list holds every lever that fits the workload's shape, anything the user named, and any newer lever that the existing guidance does not cover. The "out" list gives each excluded lever a line of its own, with the reason written beside it.